**Keeping retained requests inside your EFS bucket**

Enterprise Frontier Safeguards (EFS, beta) stores retained Claude prompts and responses in a Cloud Storage bucket that the platform owns on Google Cloud. A linked project's requests can still be retained by Anthropic outside that bucket if either of two Google settings is on for Claude models. Those settings are data retention and data sharing, and both have to be off in all linked projects before EFS is turned on. They begin off in a new project. Platforms using the Cyber Verification Program should consult their account team ahead of any change to them.